**Choosing how much access to give on a shared Claude doc**

The right access level in Claude Docs depends on what a person needs to do. A colleague who only has to read a launch brief should be a Viewer. One who should leave feedback without changing the text fits the Commenter level, which adds commenting to reading. A co-author who will rewrite paragraphs needs to be an Editor, the level that covers reading, editing, and commenting. Even an Editor can't rename the doc or delete it, because Claude Docs reserves both for the doc's owner.